**Q: Our logo is dark navy and I'm worried it'll vanish on a dark background. Am I stuck with one image for my Claude Desktop extension?**

You aren't limited to a single image. An MCP Bundle (`.mcpb`), the archive that carries a local MCP server and its `manifest.json` into Claude Desktop, can provide multiple icon variants. Variants can cover light and dark themes, so you can supply a lighter version of the navy logo for the dark theme. They can also cover different sizes.

The syntax for declaring variants, along with best practices, is in the icons section of the MCPB Manifest Spec: https://github.com/modelcontextprotocol/mcpb/blob/main/MANIFEST.md#icons. Icons are PNG files with transparency.